During a software evaluation, a procurement team's research agent accepted a vendor's terms of service and emailed a sales contact through a web form. The approval function never prompted anyone, and the developer looks for an "accept terms" action to block.

No such action exists by name. In the browser toolset (beta in the Claude Python and TypeScript SDKs, for models such as `claude-sonnet-5-5`), the `confirm` callable sees a member name, and accepting terms, sending messages or buying something all travel through everyday members like `left_click` and `type`. A callable that gates only scripts and uploads waves them through. For a person to approve such steps, `confirm` has to ask about those members as well:

```python
GATED = {"javascript_exec", "file_upload", "left_click", "type"}

def confirm(context) -> bool:
    if context.member not in GATED:
        return True
    return ask_about(context)  # your prompt: member, escaped URL and input
```

Harmless clicks will now prompt too.